"This session belongs to another account" is a Claude Code dialog that means your sign-in changed after the conversation started. Two variants mean the same thing: "This session belongs to another organization" and "This session belongs to another workspace". If you stay on your current sign-in, that account receives the conversation's history, including files Claude read.